**Why would a Compliance API remote session endpoint send me a 429 while `anthropic-ratelimit-requests-remaining` shows plenty left?**

You have likely exhausted the second request budget that the remote (cloud) session endpoints carry on top of the shared 600-requests-per-minute limit. On a 429 from that budget, any `anthropic-ratelimit-*` headers describe the shared limit, so they tell you nothing about the budget that stopped you.

The `retry-after` header won't give you the reset time either. For this budget it is always `1`, which is a minimum wait in seconds. Wait at least that long and retry. If the 429 comes back, back off exponentially instead of retrying every second. Keep your pagination cursor where it was, since the failed request returned no data.